On a small Alpine Linux box in his home lab, Ravi tried Claude Code through the apk package manager. The experiment is over, and he wants the system back as it was, with no leftover package source or key.

For an apk installation of Claude Code, removal covers three things: the package, the repository line, and the key. Ravi runs:

```sh
apk del claude-code
sed -i '\|downloads.claude.ai/claude-code/apk|d' /etc/apk/repositories
rm /etc/apk/keys/claude-code.rsa.pub
```

The first command deletes the `claude-code` package. The second edits `/etc/apk/repositories` and drops the line containing `downloads.claude.ai/claude-code/apk`. The third deletes the key file `claude-code.rsa.pub`. If typing `claude` still starts the program after all three, Ravi most likely has a second installation or an alias from an older installer.